A clinic administrator keeps every client file in Clio and is nervous that adopting a new AI plugin means moving years of records. The cold-start-interview skill in Anthropic's claude-for-legal legal-clinic plugin states that it does not replace a clinic's existing case management. If the clinic runs on Clio, the plugin works alongside it, and the records stay in the system the clinic already uses. Whether the two can be linked directly is not settled: the skill describes a Clio MCP integration as an open question and points to the plugin's `.mcp.json` file. After a connector is added or removed, the supervising professor can re-check what is actually connected with:

```
/legal-clinic:cold-start-interview --check-integrations
```